Understanding an existing codebase 90% faster is one result Anthropic's customer story reports for developers at Classmethod. Generating whole logic blocks from detailed designs and building comprehensive test suites are two other jobs it names. All three were done with Claude Code, which the Japanese cloud integrator used at every stage of its coding workflows, starting with initial implementation and ending with final review.